Claude Code Review, which reviews pull requests as part of Claude Code, is billed on token usage through usage credits. That billing is separate from the usage included in the organization's plan. The charge goes to the organization as a whole: neither the developer who opened the pull request nor the one who requested the review is billed for it.